**An error that backoff won't outlast**

Exponential backoff suits 500 and 529 responses from the Claude API, since those conditions are retryable. It does nothing for a request whose `thinking` block was produced before the system prompt, tools or an earlier message got edited: on Claude Sonnet 5.6, for instance, an unchanged body keeps failing however often it is resent. A token count of that conversation through `count_tokens` can hit the same refusal. The error in question is the history-editing 400, worded "The block is bound to a different conversation".